**`claude mcp add --web` when the connector is already on your account**

`claude mcp add --web` asks you to finish connecting when your claude.ai account already holds a connector (an MCP server added on claude.ai) at the address you gave. Sign in on the page that opens, or connect it at claude.ai/customize/connectors. Should the page show no Connect while the command is still waiting, press Enter in the terminal, and Claude Code checks whether the server works without a sign-in. This case belongs to Pro, Max, and Ultra plans on v2.1.330 or later; Team and Enterprise plans use their own steps.